Claude's Admin API covers Workload Identity Federation (WIF) as well as the rest of organization administration. Through it you create and manage three resource types programmatically: service accounts, federation issuers and federation rules. The WIF endpoints use the same `/v1/organizations` path prefix as the other Admin API endpoints. Typical uses are holding federation configuration in infrastructure as code, provisioning it from CI, and reproducing one configuration in several organizations without repeating the work in the Claude Console. Each request authenticates with an OAuth bearer token carrying the `org:admin` scope.